A tool in the Claude Messages API can be kept out of the initial system prompt. In that case it stays unloaded until it comes back from tool search by way of a `tool_reference`, and nothing else loads it. The switch for this behavior is an optional boolean on the tool, `defer_loading`, which must be true for the deferral to apply.

```
defer_loading: optional boolean
```